**Q: Two config files here reference IDs ending in `20250514`, and a third has `claude-opus-4-1-20250805`. Are any of them usable on the Claude API?**

None of them is, if the `20250514` IDs are these two. Claude Sonnet 4 (`claude-sonnet-4-20250514`) and Claude Opus 4 (`claude-opus-4-20250514`) were both retired on Jun 15, 2026. Claude Opus 4.1 (`claude-opus-4-1-20250805`) followed on Aug 5, 2026. Those dates hold for the Claude API and for the platforms on its schedule: Claude Platform on AWS, Claude Models on Google Cloud (Anthropic managed) and Microsoft Foundry. Amazon Bedrock and Claude Models on Google Cloud (Google managed) set their own schedules. For the two Opus entries, the suggested replacement is `claude-opus-5-6`, and the current Sonnet is `claude-sonnet-5-6`.